`pipeline-review` and `crm-hygiene-check` are two skills in the sales plugin of Anthropic's knowledge-work-plugins repository. The `pipeline-review` skill reports the health of a pipeline stage by stage, covering coverage, aging, conversion and at-risk deals. The `crm-hygiene-check` skill audits opportunities in the CRM (the customer relationship management system) for missing fields, stale dates and stage mismatches, and that audit is read-only.